**Smart home control, data syncing and repetitive tasks from a chat**

Controlling smart home devices, syncing data between productivity apps and handing off repetitive tasks can all be requested from within a Claude chat, according to one Claude marketplace listing. The user asks in simple natural language, and Claude does the work. That claim comes from the entry for IFTTT and describes Claude with IFTTT connected.